# Code review: a Python survey summary built on Claude compliance activities

This function takes activities from the `data` array of `GET /v1/compliance/activities` in the Claude API and summarizes an organization's in-app surveys.

```python
def summarize(activities):
    surveys = {}
    for a in activities:
        kind = a.get("type")
        if kind == "claude_survey_created":
            surveys[a["survey_name"]] = {"responses": 0}
        elif kind == "claude_survey_response_submitted":
            surveys[a["survey_id"]]["responses"] += 1
        elif kind == "claude_survey_deleted":
            surveys.pop(a["survey_id"], None)
    return surveys
```

**The key is wrong.** `survey_name` on `claude_survey_created` is deprecated and always empty, as the survey's name is no longer recorded. Every survey would share one blank key. Use `survey_id`, a tagged ID like "srvy_01HX...", which all three activities carry.

**The count can run high.** `claude_survey_response_submitted` records that a member submitted a response to a survey run by their organization, but a retried submission can leave more than one record for a single response. Label the figure as a count of records. The record also omits the response content, so the answers cannot be read from it.

**The deletion branch discards a useful number.** `claude_survey_deleted` means that an organization admin permanently deleted a closed survey along with every response collected for it, and `response_count` is the number of submitted responses deleted.

```python
def summarize(activities):
    surveys = {}
    for a in activities:
        kind = a.get("type")
        if kind == "claude_survey_created":
            surveys.setdefault(a["survey_id"], {})
        elif kind == "claude_survey_response_submitted":
            s = surveys.setdefault(a["survey_id"], {})
            s["submission_records"] = s.get("submission_records", 0) + 1
        elif kind == "claude_survey_deleted":
            s = surveys.setdefault(a["survey_id"], {})
            s["deleted_responses"] = a["response_count"]
    return surveys
```